Priya runs a small online shop and is extending the email agent demo from the `anthropics/claude-agent-sdk-demos` repository. She has written a React timeline that shows where her parcels are, but she left the file next to her action scripts and isn't sure it belongs there.

The email agent's UI State and Components Specification gives such views a folder of their own. A component is a React view that renders stored UI state in the chat interface. Custom components are `.tsx` files in `agent/custom_scripts/components/`, and dynamically loaded components go in `client/components/custom/`:

```
agent/custom_scripts/
└── components/
    ├── spending-chart.tsx
    ├── package-timeline.tsx
    ├── task-kanban.tsx
    └── [custom-component].tsx

client/components/custom/
└── (dynamically loaded components)
```

Priya moves her file to `agent/custom_scripts/components/package-timeline.tsx`. Any further view she writes goes in the same folder as another `.tsx` file.